A tab sometimes crashes while a ski-resort snow-report collector on `claude-opus-5-5` is working. The developer's code that describes open tabs responds by raising `ToolError("tab gone")`, expecting Claude to see it and recover. Instead the whole job halts.

In the SDK browser toolset (beta), that code is the driver's `_browser_state` method in Python, or `browserState` in TypeScript. The SDK calls it after every call that returns a result, including refused and failed ones. It has to return every open tab, and whenever any tab is open, exactly one must be active.

An exception inside it isn't treated like a member's error. Whatever it raises, `ToolError` included, leads the SDK to raise `ToolsetUsageError`, which stops the run and shows Claude nothing. The fix is to handle the crash inside the method, list the tabs that remain open, and mark one of them active.